Adding the advisor tool to a Claude request in Go means working on the beta side of the Anthropic Go SDK. The call to use is `client.Beta.Messages.New`, the beta counterpart of `client.Messages.New`. The tool's param struct is in the beta namespace too, and the name to look for among the SDK's Anthropic-defined tools is `BetaAdvisorTool20260301Param`.